A missing `.env` file does not stop the Rust chatbot from the Model Context Protocol (MCP) client tutorial from starting. The Anthropic API key can be supplied either in that file or directly as the `ANTHROPIC_API_KEY` environment variable, so the asynchronous `main` function, marked `#[tokio::main]`, loads the file when it exists and throws away any loading error. The line that does this calls `dotenvy::dotenv()`:

```rust
let _ = dotenvy::dotenv();
```